`PostModelSwitch` hooks, which Claude Code v2.1.251 or later runs after the session's model changes, have a five-second window for getting their output into the next request. The window is measured from the moment the user sends the next prompt. If the hook is still running when those five seconds pass, Claude Code sends that request without the hook's stdout text or `additionalContext`. The output isn't lost: Claude Code attaches it to the request that follows.